`run_linter` is an example of a custom tool, one the developer defines, for an agent in Claude Managed Agents (beta `managed-agents-2026-04-01`). It is declared as an entry in `tools` on `POST /v1/agents`:

```json
{
  "type": "custom",
  "name": "run_linter",
  "description": "Run the project linter on a file",
  "input_schema": {
    "type": "object",
    "properties": {
      "file_path": { "type": "string", "description": "Path to lint" }
    },
    "required": ["file_path"]
  },
  "permission_policy": { "type": "auto" }
}
```

Under the `auto` policy a call can pause for your approval. Answer `deny` when nobody is watching the run, and never answer `allow` to every paused call.